A Claude Code `Stop` hook that blocks every time it runs will reach the block cap, where Claude Code overrides it after eight blocks in a row with no tool call from Claude. To avoid that, the script has to know whether it has already made Claude continue. It can capture its JSON input, check one field with `jq`, and let Claude stop by exiting with 0 before any other logic runs:

```bash
INPUT=$(cat)
if [ "$(echo "$INPUT" | jq -r '.stop_hook_active')" = "true" ]; then
  exit 0
fi
```

The field it tests is `stop_hook_active`, and the remaining hook logic follows this check.